An engineering manager is trying to pull the materials from a design review. Her credentials are fresh and other requests succeed, yet this one keeps failing. She had typed in an identifier for the call from memory.

When meeting assets retrieval on the Zoom MCP server fails even with a valid token, the troubleshooting guide in the partner-built Zoom plugin for Claude says the cause is most often one of three things. The token may be missing the `meeting:read:assets` scope, the permission that the `get_meeting_assets` tool requires. The `meetingId` may have been guessed instead of being the right UUID or numeric ID. Or the user may have no access to that meeting's assets.

She can work through all three: confirm the scope, replace the remembered identifier with the correct UUID or numeric ID, and check that her account has access to that meeting's assets.